Onboarding a new end customer on the Claude API involves registering a user profile, the record that lets Anthropic separate that customer's traffic from the rest of yours. In Python, the call is `client.user_profiles.create()`. The example below is for someone who uses your product, so it has no `access_type` and gets the default, `application`. If the customer were a company purchasing API access from you, the call would need `access_type="passthrough"` added.

```python
client = anthropic.Anthropic()

profile = client.user_profiles.create(
    external_user_details={"reference_id": "cust-8f2a1c", "country": "US"},
)

print(profile.id)
```